**Onboarding memo: your first week with the latency workflow**

Welcome to the team. When one of our Claude API features feels slow, we use `/claude-api latency-optimize` from the claude-api skill, and these notes should save you some surprises.

Its target is time per completed task. You get either a shorter wait you can trust or a straight answer to what you asked, not an essay on latency. Whatever you type after the subcommand is your request: a path, a change to try, a target or a question. It starts from there without asking you to repeat yourself, and a latency request in plain words is read the same way.

You are in charge of most of it. Six ground rules are fixed because they protect the result, and they apply however you like to work. Which changes get examined, how deep the work goes, how often it checks in, what form the answer takes and when it stops are your decisions. Asking one question, trying one idea, wanting a list of options or a link, and leaving it to search unattended are all intended uses.

Two of the fixed points catch newcomers.

First, the bare subcommand edits nothing. Neither does a question, a request for links, or "change nothing". In those cases you receive a description of the diff and an offer to apply it.

Second, money needs its own yes. No billed run starts without your approval. If you name a budget, every run inside it is covered and nothing past it is. If you agree to hand over to a sibling guide such as `cost-optimize`, that only starts the guide, and its sign-offs and billed runs still come back to you.